Someone reviewing a project may want four things for each task: the owner and their current work, a status of not started, in progress, blocked or done, any blockers along with how long the person has been stuck, and notes from updates about plans and challenges. To get them from Claude in Claude.ai, the user can write them out as a list of per-task fields in the prompt that requests the status tracker.